Someone whose scvi-tools run fails on normalized input, runs out of GPU memory, or cannot find a batch column needs one place that maps the symptom to a cause and a fix, whichever scvi-tools model is in use. Anthropic's bio-research plugin gathers that material in a single reference covering common issues across all scvi-tools models. The reference belongs to the plugin's scvi-tools skill and lives at `bio-research/skills/scvi-tools/references/troubleshooting.md` in the `anthropics/knowledge-work-plugins` repository on GitHub.